An e-commerce team runs its inventory assistant on servers that get redeployed often. After a redeploy in mid-conversation, the shell is back in its default folder with no variables set. A developer searches for a request setting that would make Anthropic remember the shell between calls.

The Claude API is stateless, so nothing about a shell session travels between requests. With the bash tool, Claude names commands in `tool_use` blocks, while the bash process lives entirely in the developer's application. That application determines when the session starts, how long it lives, and when to restart it. The working directory and environment variables persist only because the application keeps one bash process alive across tool calls. The team has to manage that process's lifetime in its own code, including around redeploys.